A busy internal documentation bot at a telecom company already handles requests all day. The security team would like its data encrypted with a key that the company controls, and the developer proposes trying the key for a week and removing it if anything breaks.

On Claude Platform, a workspace with Enterprise Frontier Safeguards (EFS, in beta) accepts a customer-managed key under **Encryption key** on the Data retention page of the Claude Console. The key must already be created in the company's key management service and registered with Anthropic.

A trial week isn't possible, because attaching a key is permanent. The key also disables some features, which the developer should check, along with the limitations of customer-managed keys, before saving. Since this workspace already serves traffic, as much as a day may pass between saving and the key taking effect.